For a quarterly cleanup, a data analyst at a Zoom partner needs a list of every account tied to her company, grouped by kind, and then a closer look at a few of them. The Zoom Commerce API covers both steps in its Account Management tag, according to the Commerce reference in the partner-built Zoom plugin (GitHub repository anthropics/knowledge-work-plugins).

```
GET https://api.zoom.us/v2/commerce/accounts
GET https://api.zoom.us/v2/commerce/accounts/{accountKey}
```

The first call, `getAllAccounts`, gets the list of all accounts associated with a Zoom Partner/Sub-Reseller, by the account type. The second, `getAccountDetails`, gets the account details for a Zoom Partner, Subreseller or End Customer, with the account named by `{accountKey}`. The reference adds that the exact scopes for each operation should be checked on its Zoom API Hub page before implementation.